The create-version response and the List Skill Versions API are the two places to get the ID that pins a custom Agent Skill on the Claude API. In the Python SDK, the ID is the `id` of the object returned when you upload a version:

```python
from anthropic.lib import files_from_dir

client = anthropic.Anthropic()

new_version = client.skills.versions.create(
    skill_id="skill_01AbCdEfGhIjKlMnOpQrStUv",
    files=files_from_dir("financial_skill"),
)

skill_entry = {
    "type": "custom",
    "skill_id": "skill_01AbCdEfGhIjKlMnOpQrStUv",
    "version": new_version.id,
}
```

Version IDs are always strings. Put quotes around them in JSON or YAML, including values that look numeric.